A student named Aisha is new to Claude Code and works in an interactive terminal session. She wants the help screen, types too fast, and submits `/hepl`. She wonders whether something ran by mistake. The reply is:

```text
Unknown command: /hepl. Did you mean /help?
```

Nothing ran. When a `/` name submitted in an interactive terminal session matches no command in that session, Claude Code reports the name and stops there. It also suggests the closest command name or alias that the command menu lists in that session, which here is `/help`. Had Aisha typed something with no close match, the message would have ended after the name, without a suggestion.

She can simply run `/help`. This reply is specific to interactive terminal sessions; in other sessions, such as `-p` runs, Claude Code sends an unmatched name to Claude as a normal message.